**More coverage, often more time**

More comprehensive results, paid for with higher token usage and often a longer total execution time: that is the trade Anthropic describes for teams that run agents in parallel. One agent is bounded by its context limits when it searches a large information space, while several agents cover more ground. Parallel execution beats doing all of that work in sequence, yet the sheer increase in computation often makes the system slower than a single agent. Anthropic's January 23, 2026 article "Building multi-agent systems: When and how to use them" puts it this way: "The primary benefit of parallelization is thoroughness, not speed."